**Do I need `networkPolicy` in my MCP tunnel values, and must I list same-namespace servers?**

*I'm adding a forward proxy to a Claude Enterprise MCP tunnel on Helm. I assumed MCP servers in the release's namespace are always allowed.*

Include `networkPolicy` in `values.yaml` only if you use the chart's egress policy. Otherwise omit it.

Your assumption holds only until the first `mcpServers` entry, which ends the default rule that allows pods in the release's namespace. So list all your MCP servers under `networkPolicy.egress.mcpServers`, same-namespace ones included. An entry can use labels with a namespace, or a CIDR:

```yaml
networkPolicy:
  egress:
    enabled: true
    mcpServers:
      - {labels: {app: docs-mcp}, namespace: docs, port: 8080}
      - {cidr: 10.0.12.7/32, port: 9000}
```

The policy must allow the forward proxy as well.